`/add-commerce-flow` is a command in commerce-builder, a Claude Code plugin from the GitHub repository anthropics/commerce-agents. It takes one argument, the name of a flow:

```
/add-commerce-flow <flow>
```

A flow is one shopping or merchant capability, such as search or pricing. The command adds a single flow to a commerce agent that already exists and is built on the repository's reference packages. It does three jobs: it copies the flow's skill from the reference, wires the tools that the flow calls, and authors the flow's first eval cases.